**Two products on Claude Opus 5.5: one has rare short pauses, the other pauses before every single turn. Same caching setup for both?**

Probably not. For the first, keep the 5-minute prompt cache warm with keep-alive requests if just 1 or 2 gaps in 20 last 5 minutes to an hour and none tops about half an hour. At default effort that measured 8% to 13% cheaper than the 1-hour duration on Opus 5.5, and 8% to 16% cheaper on Claude Sonnet 5.5.

For the second, where a pause of over 5 minutes precedes each turn and few exceed an hour, choose the 1-hour duration. On both models, keep-alives cost a few percent more at 6-minute pauses and over 50% more at 45-minute pauses.